Two developers at a small studio are planning Windows apps. Aisha just needs participants to appear in a window and look as good as possible. Tom wants to run his own visual effects on each participant's picture and keep a recording. They wonder whether they should display video the same way.

They should not. The Zoom Video SDK for Windows has two rendering approaches, and the Windows reference in the partner-built Zoom plugin (anthropics/knowledge-work-plugins) assigns each a purpose.

Aisha's case fits the Canvas API, `IZoomVideoSDKCanvas::subscribeWithView(HWND)`, which the reference marks as recommended and lists for standard apps and best quality. The SDK renders straight to her window.

Tom's case fits the Raw Data Pipe, `IZoomVideoSDKRawDataPipe::subscribe(delegate)`, marked as advanced and meant for custom processing, effects and recording. He receives YUV420 frames and has to render them himself.